**A `running` session whose agent is only waiting**

Status `running` normally means active execution, yet a Claude Managed Agents session (beta) can keep that status while its agent merely waits for other work to complete. Forcing the session to `idle` with an interrupt, in order to update the agent configuration, ends that awaited work. A developer should weigh that loss before interrupting. The situation arises in sessions that use async tools.